For a recording that comes with AI insights, the Zoom Meeting SDK for Windows has an AI Companion feature described as AI-enhanced recording. Developers will find it under the identifier `SMART_RECORDING`. The description and the asset are both given by the AI Companion guide in the partner-built Zoom plugin for Claude, which states that AI Companion features need a meeting in progress (`MEETING_STATUS_INMEETING`), host privileges for starting them, and activation in Zoom account settings.